The Adobe Experience Manager plugin for Claude operates within the user's permissions in Adobe Experience Manager (AEM). Its Claude marketplace listing states this in one sentence: "All changes respect your AEM permissions." The word "all" makes the statement cover every change made through the plugin, which the listing says can create, edit and publish pages and content fragments.